An argument breaks out on the team behind a houseplant-shop quiz that runs on Claude Haiku 4.5 with a custom `top_p`. One developer says the setting surely wipes out the AI-generated marking. Another says the marking survives anything. The shop wants the marking present.

Neither claim matches how Anthropic states it. On Claude Opus 4.6, Claude Sonnet 4.6, Claude Opus 4.5, Claude Sonnet 4.5, Claude Haiku 4.5, and Claude Opus 3 (model access on request), output "might not" carry Anthropic's text watermark when a request sets `temperature`, `top_p`, or `top_k` to a non-default value. Loss of the watermark is possible, not certain, which also means its presence can't be counted on. Since the shop needs it, the team omits all three sampling parameters from the quiz requests and checks that its client library isn't setting any of them.